`IMESSAGE_ACCESS_MODE` and `IMESSAGE_STATE_DIR` are two environment variables that affect how the Claude Code iMessage plugin handles its access configuration. Setting `IMESSAGE_ACCESS_MODE` to `static` disables runtime pairing, and the plugin then reads `access.json` only. `IMESSAGE_STATE_DIR` overrides the directory in which `access.json` and pairing state live, which is `~/.claude/channels/imessage` by default.